**Q: Which auth flag for MCP Inspector CLI in CI?**

Use `--stored-auth-only`. With that flag, the MCP Inspector CLI never starts an interactive OAuth sign-in, never starts a step-up authorization, and never opens a browser on its own. It takes tokens from the shared store if they are there. If they are not, the run fails immediately with `auth_required`, which exits with code `3`. Without the flag, the CLI's default is a loopback OAuth flow that opens a browser and waits on a localhost callback, which a CI job can't complete.

```bash
mcp-inspector --cli --config ./ci-servers.json --server my-server \
  --stored-auth-only --method tools/list
```